A startup CTO drafting a quarterly plan wants a real example of how long it took a company to go from comparing tools to running automated workers on live tasks. Freedom Forever, a residential solar installer with a 50-person software and product team, offers one timeline in Anthropic's case study. Developing and running its benchmark, which tested agent frameworks on mock permit websites, took about three weeks. The company launched its first production agents two weeks after that. Freedom Forever had explored building on other agent frameworks, and each showed promise in limited contexts, but Claude Agent SDK handled the full complexity of its web automation workflows and proved the easiest to build on. The core agent loop needed little custom work, because the SDK handled most underlying complexity out of the box.